**Q: I declared a variable as `*anthropic.BetaManagedAgentsBedrockMemory` for the result of a Bedrock `Memories.Get` call in Go, figuring every type under the Bedrock namespace has "Bedrock" in it. Why is that wrong?**

The naming isn't uniform. In the Anthropic Go SDK (anthropic-sdk-go), the beta methods of `client.Beta.Bedrock.MemoryStores.Memories` return types without "Bedrock" in their names. `New`, `Get` and `Update` return `*anthropic.BetaManagedAgentsMemory`, `List` returns a cursor page of `anthropic.BetaManagedAgentsMemoryListItemUnion`, and `Delete` returns `*anthropic.BetaManagedAgentsDeletedMemory`.

The sibling service `client.Beta.Bedrock.MemoryStores.MemoryVersions` does use the word. Its `Get` and `Redact` methods return `*anthropic.BetaManagedAgentsBedrockMemoryVersion`, and its `List` method returns a cursor page of that type. Params structs for both services include "Bedrock", for example `anthropic.BetaBedrockMemoryStoreMemoryGetParams`. Declare your variable as `*anthropic.BetaManagedAgentsMemory`.